**Q: I'm about to stream a Claude Code session. I believe there's an environment variable that hides my email on screen. True?**

True. `IS_DEMO`, added in Claude Code 2.1.0, hides your email and organization from the UI, which is useful for streaming or recording sessions. That release added three other configuration options. The `language` setting configures Claude's response language, for example:

```
language: "japanese"
```

The `respectGitignore` option in `settings.json` gives per-project control over how the @-mention file picker behaves. Finally, the `CLAUDE_CODE_FILE_READ_MAX_OUTPUT_TOKENS` environment variable overrides the default file read token limit.